Two situations let a Claude Platform developer leave Verification Portal enrollment links out: no end customer needs an Anthropic program through the platform, or the organization isn't enabled to create the links. The second situation looks, in the API, just like asking about a user profile that can't be found. Verify the user profile ID in the path before deciding which one you've hit, because `POST /v1/user_profiles/{id}/action_urls` returns `404` for both.